Bucketed Claude cost rows are ranked largest first unless you ask for time order, so splitting data by day doesn't in itself give a chronological list. In the beta Usage and Cost Analytics API, a time series needs a bucket width plus an explicit sort on time. That sort puts the most recent bucket at the top, which suits a feed of the latest days. The setting is `order_by=time`, and `order=asc` turns it around so that the earliest bucket leads.

```
time_bucket_width=1d&ending_at=$END&starting_at=$START&order_by=time
```